Every question that players ask a board game companion app concerns the same picture of the game board. The app's code currently encodes that picture and pastes the long string into each request to Claude, and the picture isn't published at any web address. The developer would prefer to hand it to Anthropic's platform and simply point at it.

The `file` source type in the Claude Messages API does this. An image block whose source type is `file` references an image that was uploaded through the Files API. The work has two parts: upload the board picture with the Files API first, then reference that uploaded image from the image block in the user message, next to the player's text question.

`file` is one of three image source types; `base64` and `url` are the others. The Messages API supports JPEG, PNG, GIF, and WebP images.